Sometimes a developer working on the Claude Agent SDK for Python repository wants to push without the lint checks that the pre-push git hook runs. The hook, which `./scripts/initial-setup.sh` puts in place for contributors, can be bypassed on a temporary basis by adding the `--no-verify` flag to the push command:

```bash
git push --no-verify
```